During code review, Hannah notices that a junior engineer turns every list into a JSON string by hand before returning it from their Python server's read-only lookups. The server speaks the Model Context Protocol (MCP), and those lookups are resources, data exposed to clients at a URI.

She suggests removing the conversion. The MCP Python SDK automatically serializes whatever a resource function returns, so manual conversion to JSON strings is unnecessary. The function should return the appropriate Python data structure:

```python
@mcp.resource(
    "docs://documents",
    mime_type="application/json"
)
def list_docs() -> list[str]:
    return list(docs.keys())
```

Even with `mime_type="application/json"`, the return value is a plain `list[str]`. The `mime_type` hints the format to the client, and the SDK takes care of serialization.